The `international-expansion` skill in Anthropic's employment-legal plugin (claude-for-legal repository) frames the choice between an employer of record (EOR) and a legal entity with six factors:

| Factor | Toward EOR | Toward entity |
|---|---|---|
| Headcount in 12 months | Fewer hires | More hires |
| Timeline to first hire | Short runway | Longer runway available |
| Strategic commitment | Testing the market | Long-term presence |
| Cost sensitivity | EOR markup acceptable | Scale makes entity more efficient |
| Control needs | Low; EOR employer handles local HR | High; direct employer relationship wanted |
| IP sensitivity | Lower | Higher; entity ownership cleaner |